Before his MCP tool kicks off a long data export for a museum archive, Nikhil needs the user to pick a file format. He isn't sure whether to hand out the job handle first and ask afterwards, or the other way round.

The MCP Tasks Extension answers this. SEP-2663 (created 2026-04-27, Final, with the current MCP specification authoritative for later changes) covers servers that combine task creation with multi round-trip requests (MRTR), such as a tool that requires elicitation over `InputRequiredResult` before creating a task. Such a server SHOULD resolve all MRTR exchanges synchronously before responding with `CreateTaskResult`, the reply that marks a request as running asynchronously.

For Nikhil, the order is to finish the format question through the `InputRequiredResult` exchange, get the answer, and only then return the `CreateTaskResult` for the export.